**Preventing transcript buildup in the main session**

An eval hill-climbing effort on a Claude-powered app can span many rounds, and each round's analysis involves reading transcripts. If the outer session coordinating the loop did that reading, transcript text would pile up in its context round after round. The `/claude-api hillclimb` workflow delegates the reading to a newly spawned helper in Claude Code, which hands back a proposed change and a short rationale. That per-round helper is the fresh analyzer subagent.